**Prompted progress updates replace forced ones**

Progress updates during long agentic tasks are something Claude Opus 5.6 writes on its own. That changes the approach for an agent harness, the code driving the agent loop, that was designed around Claude Opus 4.6, 4.5 or 4.1. If the harness forces status messages on a schedule, such as after every three tool calls, replace the schedule by prompting the model for progress updates.